Dmitri maintains a nightly script that collects every batch job his team has submitted to Claude. To decide when to stop, it counts the items on each page and guesses that a short page is the final one. He would rather have a direct signal.

The Claude API gives one in the response of List Message Batches (`GET /v1/messages/batches`). The `has_more` field is a boolean that indicates whether more results exist in the requested page direction. The direction matters. When he pages forward by passing the response's `last_id` as `after_id`, `has_more` describes what lies after the current page. When he pages backward by passing `first_id` as `before_id`, it describes what lies before. His loop requests another page while `has_more` is `true` and finishes when it is `false`.